**If I had any paid Claude plan when Opus 4.6 came out, I got all the finance tools, PowerPoint included. Correct?**

No, PowerPoint was the exception. As of February 5, 2026, Anthropic made Claude Opus 4.6, Cowork, and Claude in Excel available on all paid Claude plans. Claude in PowerPoint was a research preview limited to users on a Max, Team, or Enterprise plan. Cowork, which lets Claude work on files in a desktop folder, had a platform condition of its own: it was a desktop-only research preview that started with Mac, with Windows listed as coming soon.